Three days after accepting an agreement in the Claude Console, the administrator of an e-signature product is still refreshing an inbox and searching the spam folder for a confirmation. One of the company's six workspaces encrypts with the company's own AWS KMS key.

That key is the likely reason. On Claude Platform on AWS, accepting Anthropic's Business Associate Agreement (BAA) for HIPAA readiness normally produces an emailed record, sent to the address entered during account setup. If any workspace in the organization has a customer-managed encryption key, Anthropic might not email that record. One such workspace is enough for the exception to apply.

The administrator doesn't need the email. After accepting, the BAA can be downloaded from the **HIPAA compliance** card in the Claude Console, and an organization with a customer-managed encryption key should get its copy that way.